An estimator at a small machine shop builds several quotes a week and is tired of tools that ask for the shop's hourly labor figure every single time. With the Claude for Manufacturing plugin, that question does not come up on each run. Its quote-build skill, which prices make-to-order jobs line by line, resolves labor, burden and margin rates from what is already on file. The values get there through the plugin's `onboarding` skill, which runs when someone says "set us up". These rates are commercially sensitive, but `onboarding` still captures the actual values. It does not settle for a pointer to the person who holds them, such as a note naming the controller. With the real numbers captured once at setup, quote-build can look each one up whenever a cost line needs it.